# Three teams, three answers: case studies in shrinking Claude conversations

Each team below needed to replace old turns with a summary in a long-running Claude API application. The candidates were compaction on demand and compaction at a token threshold, both beta features in which Claude writes the summary on the server, and a summarizer in the team's own code.

**The team using message threads.** Their product was built on the Claude API's message threads, which ruled out one candidate at once: compaction on demand is not available with threads. Threads are handled under compaction at a token threshold, so they looked there. They accepted that the API would choose the moment, compacting when input tokens reach the trigger they set.

**The team with a live translation desk.** Operators could not be kept waiting while a summary was written. Threshold compaction happens within the request that crosses the threshold and cannot be moved to the background. Compaction on demand can run while work continues, and it starts when the developer sends a request, which let the team pick the timing. Writing a summarizer would also have allowed background work, but they had none and saw no cause to build one.

**The team with an existing summarizer.** Their pipeline already decided for itself when to summarize, replaced the whole history with the result, and sent it as a message of their own. That is the situation in which a self-built summarizer is the right choice, so they kept it. They recorded one constraint for the future: if the pipeline ever starts retaining recent turns on a model with preserved thinking, the thinking blocks in those turns will fail the prefix check.